**Does Claude Code ship its own spellchecker for the prompt box? I assumed the new setting was self-contained.**

The setting exists, but it isn't self-contained. Claude Code 2.1.235 added an optional `spellcheck` setting that underlines misspelled words in the prompt input while you type. To do the checking it uses a spellchecker you have installed, and the three it names are `aspell`, `hunspell` and `ispell`. One of those needs to be on your machine for the underlining to have a tool to rely on. The setting is optional, so it is your choice whether to use it.